**Can the Claude Console generate a customer-managed key for me?**

*I expected a "create key" button in my EFS workspace settings. I want our data encrypted with our own key.*

The key is created on your side, not in the Console. For Enterprise Frontier Safeguards (EFS, in beta on Claude Platform), the order is:

1. Create a customer-managed key in your own key management service.
2. In the Claude Console, open the Data retention page, select **Organization** at the top, and register the key with Anthropic under **Encryption keys**.
3. Select the key for the workspace under **Encryption key**.

Step 3 is possible only after the first two are done. Before you save, note that attaching a key to a workspace is permanent and turns off some features.